Nadia, a data analyst whose team uses AWS, wants to watch Claude operate a browser on her laptop this afternoon, and she needs a checklist of what to install.

She wants Anthropic's reference implementation of computer use, the feature that lets Claude request mouse, keyboard and screenshot actions. As taught in the Claude Academy course "Claude with Amazon Bedrock", setup has three prerequisites:

1. A Docker runtime installed on her system. Any runtime works, such as orbstack.dev.
2. An AWS profile configured locally, usually named "default". The profile name is in the AWS credentials file.
3. The reference implementation from the Anthropic quickstarts repository on GitHub.

With those in place, a single `docker run` command starts the container. The full setup guide is in the same repository. The demo warns never to give it access to sensitive accounts or data.